**Our ticket about a blocked attestation is still open and the end date passed overnight. Did we lose the comment?**

*I'm fairly new to this and worried that expiry wiped everything.*

The comment was not lost to expiry. On the Security posture page in claude.ai, an attestation's end date keeps approaching while you wait for an answer about a comment-related refusal. When the date arrives, the attestation ends, but Anthropic keeps storing both the attestation and its comment.

Two consequences matter now. The attestation is no longer in effect, because waiting did not pause the date. The refusal is also still in place, since the arrival of the end date does not end it. Keep working with your Anthropic account team on the message you received.